"It's broken: no citations," reads a bug report on a home brewing companion app running `claude-opus-5-6`. The user had asked how yeast turns sugar into alcohol, and the reply came with no internet lookup.

This is normal for Claude's web search tool. Including it in a Messages API request lets Claude search, but with `claude-opus-5-6` and other supported models the decision depends on the request. Claude answers directly when stable knowledge suffices: established facts, math, science fundamentals, coding concepts, creative writing, brainstorming, analysis of content already in the conversation, and greetings. Fermentation basics fall in that group.

Searches happen for recent events, news or announcements; for current prices, rates, scores or statistics; for details about organizations, people or products that might have changed; and when the user explicitly asks to look something up. "What do Cascade hops cost now?" would fit. A system prompt can nudge Claude toward searching more readily.